An unreadable document still appears in the review table, as a row of `needs_review` cells with a note, because no document the user pointed at is dropped silently. Paraphrases are never to be presented as quotes, and the table is meant to show a reviewer where to look rather than stand in for reading the documents. These commitments come from the "What this skill does not do" list of `/tabular-review`, in the corporate-legal plugin from anthropics/claude-for-legal.